**`ant.sh`, the installer for Anthropic's CLI**

`https://platform.claude.com/install/ant.sh` is the script that installs `ant`, the command-line tool for the Claude API. One shell line downloads the script with cURL and pipes it to `sh`:

```bash
curl -fsSL https://platform.claude.com/install/ant.sh | sh
```

Releases of the tool are published on GitHub in the repository `anthropics/anthropic-cli`, at `https://github.com/anthropics/anthropic-cli/releases`. The repository name differs from the command name, which is just `ant`.